A background job written in Rust has nobody watching its output, so text deltas, the fragments of a streamed reply, are of no use to it. With the Claude API Rust SDK such a job can still stream and simply omit the event loop, going directly to `final_message()` for the whole response:

```rust
let params = params.max_tokens(64000);
let mut stream = client.messages().create_stream(params).accumulate().await?;
let message = stream.final_message().await?;
```

The `accumulate()` call stays in the chain because it is what makes the stream build the message. Streaming suits this example because 64000 exceeds 21,333, above which `create()` fails before sending under the default timeout.